**Q: How do I control how many agents a Claude Code dynamic workflow uses?**

Use the `workflowSizeGuideline` setting, which tells Claude what agent count to aim for in the dynamic workflows it writes. It takes one of four strings:

* `"small"`: fewer than 5 agents
* `"medium"`: fewer than 10 agents
* `"large"`: fewer than 50 agents
* `"unrestricted"`: no guideline, so Claude sizes the workflow to the task

```json
{
  "workflowSizeGuideline": "large"
}
```

Treat the number as a target. Claude Code passes the value to Claude as advice and does not enforce it as a cap, so `"large"` asks for fewer than 50 agents without guaranteeing that limit.